A junior analyst tends to rephrase requests in technical terms, returns a single figure, and hears the same question a month later. Three habits in a Claude Cowork prompt address this:

```
Here's the question from the business: "Why is gross margin down in EMEA this quarter?" Write the SQL to answer it, run it against the warehouse, and tell me what's driving the move. Then give me the chart spec to add to the dashboard so nobody has to ask again.
```

Pasting the stakeholder's question verbatim keeps the answer aimed at what they asked, in their terms. Asking "what's driving the move" requests the breakdown behind the number: which segment, which change, which date. Asking for a chart spec to add to the dashboard produces a reusable output, something the asker can refresh themselves next time.